**Agentic coding tools and non-technical contributors**

Agentic coding tools, AI systems that act as autonomous coding agents, can enable non-technical contributors, according to Anthropic's guide on scaling agentic coding. The guide gives two examples. Product managers can write requirements informed by actual codebase constraints, and designers can turn Figma mockups into functional prototypes.